A network engineer reviewing an MCP tunnel on Claude Platform, a research preview feature, may ask which inbound ports to open. The answer is none. The firewall sees only egress on port 7844, which covers both UDP and TCP, toward `2606:4700:a0::/44` and `198.41.192.0/19`. That traffic is started by cloudflared, Cloudflare's connector container inside the network. The Cloudflare servers in those two ranges are known as the tunnel edge.